**Q: I run people operations at a mid-sized company and keep rebuilding the same workforce reports by hand. Does Anthropic publish anything for Claude that does this?**

Yes. The people-report skill belongs to the human-resources plugin in Anthropic's knowledge-work-plugins repository on GitHub. It generates headcount, attrition, diversity, or org health reports from your HR data, analyzing that workforce data to surface trends, risks, and opportunities. The plugin is designed primarily for Cowork, Anthropic's agentic desktop application, and it also works in Claude Code. These two commands install it:

```bash
claude plugin marketplace add anthropics/knowledge-work-plugins
claude plugin install human-resources@knowledge-work-plugins
```